"supplied commercial rates (see the approval draft)" is all that the setup summary says about a file that contained a rate; the value itself never appears there. A rate read from a document is displayed in a single place, the internal rates section of the approval draft, alongside the name of the file it came from. It becomes confirmed only when someone says yes, and that person's name is recorded. These instructions to Claude form the file-sourced rate guardrail in the `onboarding` skill of the Claude for Manufacturing plugin.